Suppose a host application has a local filesystem skill named `refunds`, and a connected Model Context Protocol server also serves one called `refunds`. The served skill may neither hide the local one nor stand in for it without notice, and the same holds between two servers. To prevent this, the Skills Extension (SEP-2640, Final status, created 2026-04-23) obliges hosts to give servers host-assigned labels and to look names up in a per-origin namespace.